**Q: I'm writing error handling across several Claude SDKs. What does each one raise when `max_tokens` is too large for a non-streaming call?**

The threshold is 21,333, and a value over it produces these results:

| SDK | Result |
| --- | --- |
| Python | `ValueError` |
| TypeScript | `AnthropicError` |
| Ruby | `ArgumentError` |
| Go (`MaxTokens`) | An error |
| Rust | An error |
| C#, Java, PHP, the CLI | Nothing is raised |

The last group never refuses for the models in the Claude models list. The request simply runs until its timeout, so in C#, Java, PHP and the CLI the timeout is the failure to plan for. The refusals in the other five belong to the SDKs, and the Claude API has no matching rule.